# Incident note: one Pydantic model, two different results

**What happened.** A Python team used a Pydantic model for JSON outputs, the form of Claude structured outputs that returns schema-conforming JSON, through the Python SDK helper. Requests to `claude-sonnet-5-6` succeeded. The team then took the model's raw JSON Schema and sent it as a strict tool (`strict: true`). The Claude API answered with a 400 error that named `x-order`.

**Cause.** A field carried a custom `x-order` keyword, added through Pydantic's `json_schema_extra`. Most keywords outside JSON Schema are rejected with a 400 error that names the keyword. OpenAPI's `nullable` is another example, and Zod's `.meta()`, ArkType's `.configure()`, and an MCP server's schema sent as a strict tool can introduce such keywords too. The Python and TypeScript helpers for JSON outputs relocate them into `description`, which hid the problem. Strict tools and raw schemas retain them, so the team had to delete `x-order` itself.

**Related findings from the schema audit.**

* A few keywords fail only in certain positions: `example`, and Pydantic's `ge`, `gt`, `le`, `lt`, `multiple_of`, `max_digits`, and `decimal_places`. On an object, or next to `anyOf` or `$ref`, they return a 400 error. In any other position the API accepts them and does not enforce them.
* Numerical constraints such as `minimum`, `maximum`, and `multipleOf` return a 400 error.
* Among array constraints, only `minItems` with a value of 0 or 1 is allowed.
* Most SDK helpers can transform a schema that contains unsupported constraints.

**Caveat.** Some rules and limits differ on Claude 5.5 and earlier models.